Skyline's nightly test management module was coded in Java as part of the LabKey Server scientific data web portal. Brendan MacLean, principal developer of the Skyline protein analysis software, stopped adding features to it after losing the developer who maintained it, three years before Anthropic's article on his Claude Code work. Once a skilled LabKey developer had created setup documentation using Claude Code, MacLean spent less than a day adding features he had wanted for years and updating the page layout with CSS.